The owner of a bicycle shop earns most of his money at the counter and a little through a web store. He wants one report showing total sales and what his online ads earned back, and he wonders whether the total belongs in the ad calculation.

Anthropic's Small Business plugin addresses this in its chain-seams guide, which covers seams, the points where one skill passes a value to another. Before passing anything across a seam, Claude is told to ask what the value measured and whether the receiving skill measures the same thing. When the answer is no, the value still crosses, but "as labelled context, never as an input to arithmetic."

For the bicycle shop, company-wide sales can appear in the report with a label. Ad return is computed against online revenue, the base that the ads can reach, and the output names both figures.